**Q: We want daily usage split by chat project, by connector and by skill. Which Claude Platform Organization API endpoints give us those breakdowns?**

Each breakdown has its own analytics endpoint:

```
GET /v1/organizations/analytics/apps/chat/projects
GET /v1/organizations/analytics/connectors
GET /v1/organizations/analytics/skills
```

Get Chat Project Usage, the first one, returns per-project activity. Get Connector Usage, the second, reports per-connector usage, and Get Skill Usage, the third, reports per-skill usage. All three cover a given day and use cursor-based pagination, so results come back in pages tracked by a cursor. Watch the project path, which sits deeper than the others, under `apps/chat`.